**Camera on/off and mute buttons in a Zoom Video SDK web app: which calls?**

All of them are methods on the media stream, the object that `client.getMediaStream()` returns after the session has been joined. In the Zoom Video SDK for Web, video has a start and a stop call, and audio has four calls: start, mute, unmute and stop. The video-sdk/web skill in the partner-built Zoom plugin, kept in Anthropic's knowledge-work-plugins repository, awaits each one:

```javascript
await stream.startVideo();
await stream.stopVideo();

await stream.startAudio();
await stream.muteAudio();
await stream.unmuteAudio();
await stream.stopAudio();
```

A camera button maps to `startVideo()` and `stopVideo()`, and a mute button maps to `muteAudio()` and `unmuteAudio()`.